`sources.reply_mode.slack_workspace` is one of the read-only nested attributes of the `anthropic_beta_claude_tag_slack_channel` resource in the Anthropic Terraform provider, which is in public beta. That resource represents a Slack channel set up for Claude Tag. The attribute exposes a single field, `slack_workspace_id`, a read-only string that holds the workspace's identifier. Its value starts with the prefix `slws_`.